Two mistakes are possible when prompting a Claude Managed Agents (beta) agent about dynamic workflow runs. One is saying nothing, which leaves the agent with the ability to start runs and no guidance on using it. The other is demanding a run for every task, which spends tokens on each participating agent even for small jobs. The fix for both is a conditional instruction, such as "When you're asked to review more than a few contracts, start a workflow run that reads them in parallel and combines the findings." A line like this belongs in the system prompt of every agent created with `"workflows": {"type": "enabled"}`.